Hana is chief technology officer at a mid-sized retailer with a small operations staff. A colleague suggests running Claude Code sessions on the company's own servers simply because the option now exists. Hana wants to know which arrangement Anthropic itself advises.

For most enterprises, Anthropic still recommends the hosted offering, in which Claude Code sessions run on Anthropic's infrastructure. Its reason is that the hosted offering leaves the organization nothing to run or maintain. The alternative, self-hosted environments, entered public beta on Aug 6, 2026 and runs sessions on infrastructure the organization owns. Anthropic says that route needs a team to own setup and upkeep, and that it is meant for teams whose network, tooling, or compliance requirements call for it. Without such a requirement, and with few people to spare, Hana's retailer fits the case for staying hosted.